**Shadow mode plus Validate tool calls: do denied tool calls still run?**

Yes, they run. In Inference hooks for Claude Enterprise, **Validate tool calls** sends the tool calls in each of Claude's responses to your AI security server as tool call frames. In shadow mode, where verdicts are returned but not acted on, your server keeps receiving those frames and can answer deny, yet no tool call is blocked. That lets you see how your tool rules would behave on real traffic. The frames arrive only if **Enforce verdicts** and **Check prompts and tool calls** are both on. **Validate tool calls** has no effect without the first, and it shows as off without the second. It is on by default in a new configuration.